In a circuit-design helper, every thinking block that Claude returns is stored and sent back on later requests. The developer plans to condense the early design discussion, keep the newest turns as they are, and slice the history at an arbitrary index. Keep-tail compaction, in beta on the Messages API for select models behind `compact-2026-09-04`, does the condensing: older turns go into a compaction request and the recent ones follow the returned summary block, thinking blocks included.

The arbitrary slice is the risk. When an app sends thinking blocks back on a model with preserved thinking, the thinking in the kept turns is valid only while the conditions for kept thinking hold, and one of those conditions limits where the cut may fall. A cut between an assistant reply and the next `user` message meets that particular condition.